A spreadsheet-formula helper has just changed its homepage, and an account manager is about to warn all clients of an outage until Anthropic signs off. One client also suggests disconnecting and reconnecting "to refresh things."

No outage notice is needed, but the client should be talked out of that idea. While a change to a live Linked billing app (Claude Platform OAuth, beta) awaits Anthropic's approval, customers who already linked their organizations stay linked, and the requests billed to them keep working. A customer who unlinks, however, can link again only through a person on the app's **Test users** list in the Claude Console, which holds up to 10 people. During the same period, any change to a customer's spend cap follows the rules for caps while testing until Anthropic approves the change.